**Q: Bot is listed in the `steward:` block, repo is On, still nothing on its PRs. Any user-level filters I should check?**

There are two, and both apply to bots listed in `.claude/skills/steward/SKILL.md` on github.com. Claude Code's PR Steward doesn't start on the bot's pull request in either case:

- **Runs for** is set to **Listed users only**, and the listed users don't include the bot's login. Ask an Owner of your Claude organization to add the login.
- **Excluded users** includes the bot's login. Ask an Owner to remove the login from that list.

After the Owner makes the change, comment `@claude steward` on the bot's pull request. Listing the bot in the `steward:` block doesn't override either setting.